**Staffing case review, and the field that API users must add**

Plan for your own people to go through Safety Cases on any workspace that uses Enterprise Frontier Safeguards (EFS), a Claude Platform beta, because EFS never runs with Anthropic Human Review on. Console users get the switch-off as part of saving the workspace, with a delay of up to 2 hours. Admin API users have to ask for it explicitly: naming a Google Cloud Storage bucket isn't enough, so the same attach request sets `inference_data_privacy.human_review` to `{"type": "disabled"}`.